Rosa maintains billing scripts at a logistics company. She picked her favourite model in Claude Code weeks ago, yet today's answers feel different and she suspects she is talking to something else.

Her suspicion may be right. Claude Code runs a session on the model you set, or on your account's default if you never set one, but a session can still end up on a different model. In an organization that controls models, administrators can block models or set a default that overrides the model you saved. Claude Code can also switch to a fallback model, a substitute it can use when your model is unavailable or when a safety classifier flags a request.

Rosa runs `/status` in her session to see which model she is on. If she wants a different one, she runs `/model` to change it.